**K in the plateau rule**

K is the number of consecutive low-gain rounds that ends a `/claude-api hillclimb` loop on a Claude-powered app when the "until plateau" option is selected. A round counts toward K when the target metric improves by less than delta, the agreed improvement threshold. K must be 3 or more, because two flat rounds are too few to call a plateau. The rule has a second exit as well: the loop ends if a guardrail metric, meaning a recorded metric that must hold steady, regresses outside noise. Either exit is followed by a report.